**Domain is allowed, host still blocked: where to start?**

*I've administered Claude Tag for a while. A host has a domain entry in the right bundle, yet Claude reports it blocked. What's the first thing you'd check?*

Start by asking Claude, in the Slack thread, how it tried to reach the host. The route matters because two different settings are in play. Requests that go through Agent Proxy are governed by domain entries and connectors. In an Anthropic-hosted environment, though, a page Claude opens with its built-in fetch tool follows the network access setting of the environment the channel's sessions run in. If Claude says it used the fetch tool, your domain entry isn't involved, and the environment is the setting to change.